One misspelled key is enough to keep the proxy of a Claude Enterprise MCP tunnel stack from starting, because it refuses any configuration that holds an unrecognized key. A minimal configuration needs only `routes`. The optional fields are `log_level`, `upstream.allowed_ips`, `upstream.tls.include_system_cas` and `upstream.tls.ca_file`, and the dotted names stand for nested keys. All of these settings apply to `mcp-proxy`. A forward proxy is a different thing, and these fields don't configure it.